**Q: I support a team on Claude for Outlook. Some people can't search, others can't get it to read attachments. How do I tell a permissions problem from a client problem?**

Sort the reports by which features fail.

If the only broken features are those that look beyond the open email, such as triage, search, and free/busy lookups, mailbox access may not be approved yet. That points to the Microsoft 365 administrator.

If Claude also cannot read attachments on the open email or change an open draft, check three other causes:

- Chrome or Microsoft Edge at version 137 or earlier, in Outlook on the web
- The Microsoft Edge WebView2 Runtime, which Outlook on Windows uses to show add-ins, at version 137 or earlier
- A content blocker, such as an ad blocker